Requesting files from third parties and managing existing shares from Claude involve the tools `request_files_by_email`, `create_deposit_link`, `list_deposit_links`, `revoke_deposit_link`, `list_shares` and `revoke_share`. A deposit link is the kind of link through which such outside files are requested. These six tool names appear in the Claude marketplace listing of the connector for Voltn, a European file sharing and collaboration platform.